**Fallback credit on Amazon Bedrock, Google Cloud and Microsoft Foundry**

Fallback credit is a Claude Platform beta in which a refusal returns a token for a retry on another model. On Amazon Bedrock and Claude Models on Google Cloud (Google managed), which have no workspaces, the token is bound to your caller identity. It redeems only with the unchanged request and only on the platform that issued it. On Microsoft Foundry, the token is bound to the organization and workspace, as on the Claude API.